`get-customers` belongs to the set of skills in SuperMe, a plugin listed in the Claude marketplace on claude.com. It is meant for when the user asks how to get customers, launch or grow. Its description extends to casual questions, citing "how do I get my first 10 customers", "which channel should we test first" and "nobody replies to my cold emails".